**Q: I treat the executor's solo score as the floor for any Claude advisor pairing. Safe assumption?**

It isn't a floor. The executor is the model that runs the loop and may consult a stronger advisor, and one pairing Anthropic measured fell below its executor's solo result.

On the Chartography benchmark, Claude Opus 5.5 at `low` effort with a Claude Fable 5.1 advisor scored 61.7. That was 7 points under Claude Opus 5.5 alone at the same effort, a gap beyond run-to-run noise. Cost was about the same as running without the advisor, and the advisor was consulted on just 1 of 300 tasks.

Keep an executor-alone run in your evaluation and track the consult rate beside the score.